A passing agent version still has to face the test cases that were kept in reserve while case 1 drove the iterations. Those held-back cases are launched against the winning version in parallel and in the background, while Claude keeps talking with the founder. In Anthropic's launch-your-agent skill for building on Claude Managed Agents, the script that does this is `run-evals.sh`.